A site reliability engineer wants Claude traffic bound for Google Cloud's Agent Platform to pass through the company proxy, which checks a source label and a shared token. The Claude apps gateway handles this in one upstream entry of `gateway.yaml`: set `base_url` to the proxy's address and list the fixed headers under `headers:`.

```yaml
upstreams:
  - provider: vertex
    region: us-east5
    project_id: example-prod
    base_url: https://upstream-proxy.internal.example.com/v1
    auth: {}
    headers:
      x-source: claude-apps-gateway
      x-proxy-token: ${PROXY_TOKEN}
```

The proxy reads `x-source`, and the token comes from the `PROXY_TOKEN` environment variable rather than from the file itself. The empty `auth` block uses Application Default Credentials. Unless the proxy strips them, both headers, token included, continue on to the provider. All gateway replicas need Claude Code v2.1.277 or later for `headers:`.